The show-script assistant at a planetarium holds a fresh, correctly signed JWT whose subject is `Dome-Worker`, yet its sign-in returns `401 authentication_error`. The Claude Console's authentication history lists the reason `match_subject_prefix`.

Workload Identity Federation checks two things when exchanging an identity provider's JWT for an Anthropic token. The JWT must verify, and its claims must satisfy the federation rule's `match` block. A token can pass the first check and fail the second. The reason `match_subject_prefix` means the `sub` claim failed the rule's `subject_prefix`.

Decoding the JWT shows every claim:

```bash
jq -rR 'split(".")[1] | gsub("-";"+") | gsub("_";"/") | @base64d | fromjson' <<< "$JWT"
```

The rule says `dome-*`, and `subject_prefix` is case-sensitive, so `Dome-Worker` misses it. The developer also compares `aud`: `audience` requires an exact match, and when `aud` is an array, one element must match exactly.